Some journal entries need the controller or someone more senior even when the amount is small. Out-of-period adjustments are one such type, and top-side or consolidation entries are the other: both require approval at controller level or higher regardless of amount. That routing is set out in the typical approval matrix of `journal-entry-prep`, a skill in the finance plugin of Anthropic's knowledge-work-plugins GitHub repository.